Flagging every MES (shop-floor production system) row as unmatched is avoided when a plant has not set its work order source: `data-consolidate` assumes the ERP holds work orders and states once if it finds none. A revision check in `quote-build` or `supplier-quote-request` keeps its hard stop when the ERP's revision location is unknown, reporting where it searched. Unset plant parts and locations yield the gap "scope not set", and no data of uncertain scope is pulled. These are the ERP scope fallbacks of the Claude for Manufacturing plugin's degradation map.